Hana keeps several skills on claude.ai and uses them in Claude Code cloud sessions. One morning she notices that their names carry a prefix she has not seen there before, and she asks whether the short names she is used to typing will still work.

The prefix comes from a change in Claude Code 2.1.269. Skills synced from claude.ai in cloud sessions are now named in this form, which matches Claude Desktop:

```
anthropic-skills:<name>
```

Here `<name>` stands for the skill's own name. The bare name, without `anthropic-skills:`, still works, on one condition: nothing else may be using that name. If something else in Hana's session has the same name as one of her synced skills, she refers to the synced skill by its full prefixed name.